# How to set region, capacity, speed and time limit for a Claude API batch request (beta)

Four optional fields in `params` on the beta Create a Message Batch endpoint (`POST /v1/messages/batches`) control where and how a request is processed. In this example `MODEL_ID` stands for the chosen model's ID.

```json
{
  "requests": [
    {
      "custom_id": "summary-001",
      "params": {
        "model": "MODEL_ID",
        "max_tokens": 2048,
        "messages": [{"role": "user", "content": "Summarize the water cycle."}],
        "service_tier": "standard_only",
        "speed": "fast",
        "server_timeout_minutes": 30
      }
    }
  ]
}
```

1. **Decide on a region.** `inference_geo` is a string naming the geographic region for inference processing. The example leaves it out, so the workspace's `default_inference_geo` applies.

2. **Choose capacity.** `service_tier` takes `"auto"` or `"standard_only"`. It determines whether the request uses priority capacity, if available, or standard capacity.

3. **Pick a speed mode.** `speed` is either `"standard"` or `"fast"`, and `"fast"` enables high output-tokens-per-second inference. Some models require the `fast-mode-2026-02-01` beta header when `speed` is `"fast"`, so check whether the chosen model is one of them.

4. **Bound the working time.** `server_timeout_minutes` accepts integers from 15 through 60, and omitting it gives 60. Treat the number as an imprecise upper bound. If the request is still running when time is up, it ends in a `timeout_error`.

5. **Consider pairing the timeout with `resumption`.** When `resumption` is `{"type": "enabled"}`, the timed-out request ends with `stop_reason: "server_timeout"` instead. The exceptions are a request with no new output and one that the server cannot stop cleanly. A client that enables `resumption` can set its own timeout to the same value as `server_timeout_minutes`.